How much room an MCP App view (a rendered instance of the app's UI) has in Claude should decide its layout, and Claude reports that room in pixels. A view in the conversation, in `inline` mode, gets a `width` and a `maxHeight`. A view in `fullscreen` mode, which covers both the side panel and full screen, gets a `width` and a `height` after Claude has measured the container. These fields belong to `containerDimensions` in the host context. The view's script reads them from its `App` instance, `app`, in the MCP Apps SDK, as in this TypeScript:

```ts
const context = app.getHostContext();
console.log(context?.containerDimensions);
```